The scope test run by the operator of a self-hosted Claude Managed Agents deployment adds a scope and looks at the result. When the authorization server is a Keycloak realm that accepts the deployment's workload authorization grants, the scope to add is `roles`. The test passes only if that scope gets `invalid_scope`. It is run before the realm is used, and any other outcome means fixing that check and repeating every test.